**Running a skill in a forked sub-agent**

A skill author may want a skill or slash command to run in a forked sub-agent context, and may also want to choose which agent type executes it. Claude Code 2.1.0 (January 7, 2026) supported both wishes. The agent type goes in the skill's `agent` field, and forking is requested in the skill's frontmatter with this line:

```yaml
context: fork
```